**Q: New to this. If the network stays down, will the Zoom plugin's RTMS bot just keep retrying forever?**

It won't. The `ResilientRTMSConnection` class in the RTMS (Real-Time Media Streams) bot example, part of the Zoom plugin in Anthropic's knowledge-work-plugins repository, increments `reconnectionAttempt` on each disconnection. Once the counter exceeds `config.reconnect_max_attempts`, the class logs that it is giving up and calls `cleanup()`, which closes both the signaling and media WebSockets.

```javascript
if (this.reconnectionAttempt > this.config.reconnect_max_attempts) {
    console.error(
        `[RECONNECT] Giving up after ${this.reconnectionAttempt} attempts`
    );
    this.cleanup();
    return;
}
```

```javascript
cleanup() {
    if (this.signalingWs) this.signalingWs.close();
    if (this.mediaWs) this.mediaWs.close();
}
```